Marcus handles software purchasing for a mid-sized logistics company. An engineer has asked whether she can run Claude Code on the company's build server from the Claude Desktop app, and Marcus has to check if their subscription covers it before he replies. The company is on the Team plan.

The engineer is describing an SSH session, a feature of Claude Desktop's Code tab that runs Claude Code on a remote machine the user manages. According to Anthropic's changelog, SSH sessions are available on five plans: Pro, Max, Ultra, Team, and Enterprise.

Team is on that list, so Marcus can say yes without changing the subscription. A contractor working with the company on a Pro, Max, or Ultra plan would have the same feature available, and so would the company if it later moved to Enterprise.